Sending a conversation over the network and having the model process it are two separate jobs in every multi-turn Claude API exchange. The processing job shrinks when the repeated opening of the prompt is read from a cache, which is prompt caching. The sending job shrinks when every call after the first includes nothing but the messages added since the last one, and the feature that allows this is a message thread. Turning on caching alone leaves the upload as large as before.